**Asking the Models API instead of hard-coding thinking support**

Rather than keeping a hand-written list of models that let you turn off up-front thinking, a program can query for the answer. Calling `GET /v1/models/{model_id}` covers one model, and `GET /v1/models` covers the list. Since October 15, 2026, both Models API responses have reported whether each model accepts the setting `thinking: {type: "between_tools"}`. They do so in the field `capabilities.thinking.types.between_tools`.